The activity feed of the Claude Compliance API shows that a Claude Code managed-settings profile was created or changed, but the settings document itself is left out of those records, which carry an identifier and version as the reference to the contents. A new profile appears as `org_claude_code_managed_settings_profile_created`. A rename or a replaced settings document appears as `org_claude_code_managed_settings_profile_updated`. Removal of a profile appears as `org_claude_code_managed_settings_profile_deleted`.